Claude Fable 5.2, the current Fable model, costs $8 per million input tokens and $40 per million output tokens. That is less than the legacy Claude Fable 5.1, priced at $10 and $50. Their other headline specifications are the same: a 1M-token context window, 128K max output on the synchronous Messages API, adaptive thinking that is always on, a default `effort` of `high` on the Claude API, and a reliable knowledge cutoff of June 2026.